**Briefing: why the Zoom Docs API has 16 operations but 11 paths**

The Zoom Docs reference in the Zoom plugin (Anthropic's knowledge-work-plugins repository) reports 16 endpoint operations, 11 path templates and 6 tags. The tags are File Management with 5 operations, Collaborator with 4, Export, General Access and Import with 2 each, and File Uploads with 1. Operations outnumber paths because some path templates, which are paths with placeholders such as `{fileId}`, accept more than one HTTP method.

**`/docs/files/{fileId}` accepts three methods.** GET fetches the file's metadata (`QueryFileMetadata`), PATCH modifies that metadata (`ModifyMetadata`), and DELETE deletes the file (`DeleteFile`). The other two File Management operations have paths of their own: POST `/docs/files` creates a new file (`CreateDoc`), and GET `/docs/files/{fileId}/children` lists all of a file's children (`ListAllChildren`).

**`/docs/files/{fileId}/collaborators/{collaboratorId}` accepts two.** This path addresses a single collaborator. With DELETE, `RemoveACollaborator` removes that collaborator from the file. With PATCH, `ModifyCollaboratorRole` modifies the role that the collaborator holds on the file.

**`/docs/files/{fileId}/general_access_setting` accepts two.** Both General Access operations share it. `GetFileGeneralAccess` is the GET that retrieves the file's general access setting, and `ModifyFileGeneralAccess` is the PATCH that modifies it.

Read by method, these paths show PATCH in three roles: changing metadata, changing a collaborator's role and changing the general access setting. DELETE has two roles, deleting a file and removing a collaborator, and the path determines which one applies.